**Q: Coming from another setup where one credential opened every endpoint. Once I'm authenticated to Claude Models on Google Cloud (Anthropic managed), can I call any route?**

No. Being authenticated isn't enough, because access is decided route by route through Google Cloud IAM, Google Cloud's access control system. Each API route of Claude Models on Google Cloud (Anthropic managed) requires one permission, and all of those permissions belong to the `claude.googleapis.com` service. `POST /v1/messages`, for instance, requires `messages.create`, while `GET /v1/models` requires `models.list`. When the caller lacks the permission for the route it hits, Google Cloud answers with an HTTP 403 error. The same identity can therefore succeed on one endpoint and be refused on the next.